A yeast geneticist reads a paper whose raw data is public and wants to rerun the analysis, starting from nothing but the study's accession number. Step 0 of the nextflow-development skill, in Anthropic's Bio-Research plugin from the knowledge-work-plugins repository, handles acquiring public GEO/SRA data before any nf-core pipeline runs. It uses the script `scripts/sra_geo_fetch.py` in three stages, shown here with the example accession GSE110004:

```bash
python scripts/sra_geo_fetch.py info GSE110004
python scripts/sra_geo_fetch.py download GSE110004 -o ./fastq -i
python scripts/sra_geo_fetch.py samplesheet GSE110004 --fastq-dir ./fastq -o samplesheet.csv
```

The first command fetches study info. The second downloads into `./fastq` in interactive mode. The third generates a samplesheet, the CSV listing samples and their FASTQ files. A colleague whose FASTQ files are already local would skip Step 0, since it applies only to GEO/SRA data. The full acquisition workflow is in references/geo-sra-acquisition.md.